**`CLAUDE_CODE_PROCESS_WRAPPER`**

`CLAUDE_CODE_PROCESS_WRAPPER` is the variable that takes precedence over Claude Code's `processWrapper` setting. That setting, available on macOS and Linux in Claude Code v2.1.210 or later, puts a corporate launcher command in front of the background processes Claude Code starts. One limit applies to background sessions: they use the launcher that the background service started with.